**I've got a JPEG I want Claude to describe. How can I check its token count first with the Python SDK?**

Encode the bytes as base64, then put them in an `image` content block within the user message for `client.messages.count_tokens`. Base64 is required, because the counting endpoint rejects `url` and `file` image sources.

```python
import base64
import anthropic
import httpx2

image_url = "https://platform.claude.com/docs/images/vision-example.jpg"
image_data = base64.standard_b64encode(httpx2.get(image_url).content).decode("utf-8")

client = anthropic.Anthropic()

response = client.messages.count_tokens(
    model="claude-opus-5-6",
    messages=[
        {
            "role": "user",
            "content": [
                {
                    "type": "image",
                    "source": {
                        "type": "base64",
                        "media_type": "image/jpeg",
                        "data": image_data,
                    },
                },
                {"type": "text", "text": "Describe this image"},
            ],
        }
    ],
)
print(response.json())
```

With this example image and prompt, `claude-opus-5-6` gives `{ "input_tokens": 1028 }`.